**Lab notebook: setting up data and reps for a slide-generation eval**

*Project (illustrative).* A Claude-powered app builds a generated artifact, and the eval scores it. The goal is to hill-climb: run the fixed eval, have an analyzer read failure transcripts, change the code, and re-run.

*Entry 1, the split.* Divided the cases into train (transcripts read by the analyzer) and test (scored, never opened). The draw was random and stratified by `tags[0]`; baseline score was not used. Sized train so it would hold enough failures to show a pattern, which means a handful to a couple dozen.

*Entry 2, reps.* Outputs vary from run to run, and repeating each prompt tightens the estimate. That is most worthwhile on small sets or when the budget has room, and ours has room. Chose 3 reps. With more than one rep, results are logged as "k of N reps passed", so a case reads "2 of 3 reps passed" and not simply "pass".

*Entry 3, a catch in the runner.* It builds the artifact once and reuses it for all three reps. Reps shrink only the noise they re-sample, so the variance of the build step is untouched here, and 10 reps would not reduce it either. For reps to cover that variance, the build has to be part of what is repeated.

*Entry 4, after the baseline.* Compared train and test means. They disagree by more than noise, so the split gets re-drawn before round 1. The analyzer can still focus on the failing cases within the new train slice.